**Where the call to the search provider comes from**

The search provider receives its call from inside the FedRAMP High boundary, because the Claude for Government service makes that onward call. On the agency's side, the proxy carries a request addressed to the Claude for Government service. This two-step route is how web search works in Claude Desktop on Claude for Government.